"Run my benchmark" is the phrase that starts a personal benchmark once it has been saved as a Claude skill. Typed in any chat, it has Claude answer all five items, grade each one, and return a table of pass or fail with the reason. The Claude Academy course "AI Fluency for Scientists" (beta) sets this up with a prompt that begins:

```
Save this as a skill so that when I say “run my benchmark,” you answer all five items, grade each one, and give me a table of pass or fail with the reason.
```